"What keeps checking this thing once it's live?" asks the operations lead of a small logistics company, whose invoice-fetching agent has just left staging.

The openshell-policy quickstart in anthropics/claude-quickstarts runs Claude Managed Agents sessions in NVIDIA OpenShell sandboxes under a ceiling, a signed limit on network access. Three things work during its Run (production) phase.

CI runs this on every change to `policy/`:

```sh
agentpolicy check
```

The real prover, OpenShell's solver that compares a policy with its ceiling, has to be on `PATH`; the repository's `.github/workflows` installs it pinned by checksum. The dispatcher proves each sandbox before that sandbox's worker starts. The audit collector also keeps running, since its records are the evidence of what the agent did reach.